**Decision guide: which organization, which person, which route for Bedrock ZDR**

Offering zero data retention (ZDR) to end customers on Amazon Bedrock involves linking an AWS account to an Anthropic organization in the Verification Portal. Answer these three questions before requesting access.

**1. Where are your user profiles?** These are the profiles whose IDs you send on end customers' requests.

- *In an organization on the Claude API:* link the AWS account to that organization. Choose with care, since unlinking isn't something you can do yourself.
- *On Claude Platform on AWS:* ask your Anthropic account team how to get ZDR.
- *Nowhere, because you use Claude only through Bedrock and have no organization:* the admin creates a free account at https://portal.anthropic.com and selects **Company or organization**. This happens ahead of the access request, and you create profiles in that organization afterward.

You might find during linking that the account belongs to a different organization. If that one holds your profiles, request access in AWS again and sign in to it. If it doesn't, contact the account team.

**2. Does the organization have Legacy ZDR and also serve end customers on Claude Platform?**

- *Both are true:* accepting the terms switches on ZDR there too, across each workspace without 30-day retention. Separate that traffic before the admin accepts.
- *Otherwise:* continue.

**3. Is the person working in AWS also an admin who can accept the terms?**

- *Same person:* the Bedrock console can work. It opens the Verification Portal in that person's browser, where the account has to be linked within 10 minutes.
- *Different people:* use the AWS CLI. It gives you a link to send to the admin.

On either route, request access only when the admin is ready.